Warehouse staff ask a forklift-maintenance bot questions a couple of times an hour. The service manual is worth keeping cached between visits, while the notes for the current shift's ticket matter only for a few minutes. The developer wants two different lifetimes in one request.

A per-block TTL (cache lifetime) on the Claude API requires explicit `cache_control` markers on content blocks; automatic caching through the top-level field sets a single breakpoint and cannot do this alone. Order matters: entries with the longer TTL must appear before shorter ones, so a 1-hour entry has to come before any 5-minute entry.

```json
"system": [
  {"type": "text", "text": "<service manual>", "cache_control": {"type": "ephemeral", "ttl": "1h"}},
  {"type": "text", "text": "<ticket notes>", "cache_control": {"type": "ephemeral"}}
]
```

The second marker has no `ttl`, so it uses the 5-minute default. A 5-minute marker ahead of the 1-hour one would break the ordering rule.